# Comparison: what to replace in a Zoom Team Chat sample

The Team Chat samples reference of the partner-built Zoom plugin for Claude sets three pairs of patterns side by side. Two pairs are deprecations, which it says some of Zoom's sample chatbots may still use. The third contrasts development with production.

**Credentials (deprecation).** The old pattern writes the value into the code. The new one takes it from an environment variable.

```javascript
// Hardcoded credentials
const CLIENT_ID = 'abc123';
```

```javascript
// Environment variables
const CLIENT_ID = process.env.ZOOM_CLIENT_ID;
```

**Webhook timing (deprecation).** A webhook is the request Zoom sends to the bot's server. Awaiting long work before answering it may time out, so the replacement answers first.

```javascript
// Synchronous webhook processing (may timeout)
app.post('/webhook', async (req, res) => {
  await longRunningProcess();
  res.status(200).json({ success: true });
});
```

```javascript
// Async processing
app.post('/webhook', (req, res) => {
  res.status(200).json({ success: true });
  longRunningProcess().catch(console.error);
});
```

**State (development versus production).** In-memory state is not listed as deprecated. The reference assigns it to simple bots, which hold state in a Map or Object, for example `const userState = new Map()`. Production bots use a database such as PostgreSQL, MongoDB or Redis.

In the production example, `userState` becomes an object whose async `get(userId)` and `set(userId, state)` methods query a `user_state` table. The write is an upsert, a single statement that inserts a row or updates the existing one:

```sql
INSERT INTO user_state (user_id, state) VALUES ($1, $2) ON CONFLICT (user_id) DO UPDATE SET state = $2
```